# Loud and quiet failures in `pptxgenjs`, compared

Anthropic's `pptx` skill (anthropics/skills) lists traps in `pptxgenjs`, the library it uses to create decks. They fall into two groups: mistakes that break the file, and mistakes that give a wrong result without any warning.

| Breaks the file | Correct form, per the skill |
|---|---|
| `"#FF0000"`, or alpha inside the hex such as `"00000020"` | Six digits with no `#`: `color: "FF0000"` |
| A negative shadow `offset` | `angle: 270` with a positive offset for an upward shadow |
| `outEnd` as `dataLabelPosition` on a stacked bar or column chart | `ctr`, `inEnd` or `inBase` |
| `secondaryValAxis`/`secondaryCatAxis` on a combo series without both axis lists | `valAxes` and `catAxes`, two entries each; otherwise undeclared axis ids are written and PowerPoint discards the chart and calls the file corrupt |
| Moving `<p:notesMasterIdLst>` from its place right after `<p:sldIdLst>` | Never reorder the children of `<p:presentation>`; PowerPoint reads the original order happily |

| Goes wrong quietly | What to do |
|---|---|
| Coordinates past the edge are written, not clamped, so the shape is not on the slide | Set `pres.layout` before adding slides; the default `LAYOUT_16x9` is 10" × 5.625" and `LAYOUT_WIDE` is 13.3" × 7.5" |
| `transparency` on a shadow, or `opacity` on a fill or image, is ignored | `transparency: 0-100` for fills and images, `opacity: 0.0-1.0` for shadows |
| `letterSpacing` is ignored | Use `charSpacing` |
| `rectRadius` has no effect on `RECTANGLE` | Use `ROUNDED_RECTANGLE` |
| An options object is converted to EMU in place on first use | Build a fresh object for each `add*` call |

The skill adds two limits. Gradient fills are unsupported, so a gradient image serves as the background, and each output file needs its own `new pptxgen()`.